A museum's program director has a meeting with outside counsel next week about using AI to draft exhibit captions. He isn't a lawyer and doesn't know what to bring.

If he runs the use-case-triage skill from the ai-governance-legal plugin (anthropics/claude-for-legal) with his Role set to Non-lawyer, and the result is heading toward APPROVED, the skill has Claude ask whether an attorney has reviewed it, because approving deployment has legal consequences. When he says no, Claude is to generate a 1-page brief for the attorney covering:

- the use case and its scope
- how it maps to the registry, the team's list of classified AI use cases
- what policies or red lines (automatic-no positions) it touches
- what could go wrong in deployment
- what to ask the attorney before green-lighting

The approval is not issued until he gives an explicit yes.